Defining a site's shifts and days takes four answers. One is the pattern, whether two 8s, three 8s, two 12s, 4-on-4-off or another arrangement, including the real clock start times. The others are the start of the production day, the day that owns a shift running past midnight, and the meaning of planned production time. Multi-site plants answer once per site, and one site's answers do not pass silently to another, with the inheritance rule given in `config-profile.md`. These questions form Part 2 of the time interview in Claude for Manufacturing's `onboarding` skill.